SEP-994 is the Specification Enhancement Proposal (SEP) that adopted the communication policy of the Model Context Protocol (MCP) project. That policy sets out three things: the project's communication channels, the cases in which a channel may be private, and the places where decisions are recorded. Later changes to the policy are made through a Process SEP. Across all of these channels, the MCP Code of Conduct applies.